The MCP SDK does not automatically enforce root restrictions. Roots are the Model Context Protocol's way of granting an MCP server access to specific files and folders on a local machine, but the SDK will not reject a path merely because it lies outside them. Developers of MCP servers must implement the enforcement themselves, typically with a helper function such as `is_path_allowed()` that tests a requested path against the approved roots.